**Q: GitLab is connected to Claude. Now where do I point it at the plugin repo? It's buried in a subgroup.**

Nested subgroups are fine. With the GitLab configuration in place (beta, Claude Team and Enterprise plans), open Organization settings > Plugins & skills, go to the "Marketplaces" tab, click "Add," and choose "Sync from GitLab." Put the project's HTTPS address in GitLab repository URL, for example:

```
https://gitlab.example.com/platform/claude-plugins
```

Keep Sync automatically on if pushes should trigger syncs, pick the Default access for the marketplace's plugins, and click "Create." Before the marketplace is created, Claude reads the project's default branch and validates the marketplace file. The new marketplace takes its name from the project path.